**Free for qualifying K-12 organizations through July 30, 2028**

Through July 30, 2028, qualifying organizations pay nothing for an Anthropic Enterprise offering aimed at K-12 schools and districts in the United States. It connects directly to the academic standards of all 50 states, and its teaching skills are grounded in learning science. The name of this offering is Claude for Teachers.